A fast briefing built on the information at hand is preferred to a delayed one built on complete information when a legal incident is developing. Claude is directed to write the report promptly and not to hold it back until every fact has arrived. This direction applies to incident briefs, requested with `/brief incident [topic]`, and is written into the `/brief` skill of the legal plugin in Anthropic's knowledge-work-plugins repository.